**Building a SaaS product for other Zoom users**

A SaaS app meant for other people's Zoom accounts needs a production setup for storing tokens and a way to keep them fresh. For storage, the partner-built Zoom plugin's `zoom-oauth` skill (in Anthropic's knowledge-work-plugins repository) offers a MySQL pattern with encryption; for freshness, it offers automatic refresh middleware. Its reading path for this case also includes `troubleshooting/redirect-uri-issues.md`, the fix for what it calls the most common error. The authorization flow underneath all of this, according to the skill, is User OAuth.